# Briefing: Which Helper Does What in the Zoom Video SDK for Windows

In the Zoom Video SDK for Windows, a helper is a singleton object reached from `sdk`, the root `IZoomVideoSDK` object, and each one covers a group of features. The partner-built Zoom plugin in the anthropics/knowledge-work-plugins repository lists the navigation path for each feature in its singleton hierarchy guide. This briefing groups those paths by task.

**Camera.** `sdk->getVideoHelper()` starts and stops the camera with `startVideo()` and `stopVideo()`, changes it with `switchCamera(deviceId)`, and lists devices with `getCameraList()`.

**Audio.** `sdk->getAudioHelper()` holds `startAudio()`, the pair `muteAudio(user)` and `unmuteAudio(user)`, and the device lists `getMicList()` and `getSpeakerList()`.

**Messages.** Chat and commands travel through different objects. A chat message goes out with `sdk->getChatHelper()->sendChatToAll(msg)`, whereas a command goes out with `sdk->getCmdChannel()->sendCommandToAll(cmd)`.

**Your screen share.** Sharing begins with `sdk->getShareHelper()->startShareScreen(monitorId)` and ends with `sdk->getShareHelper()->stopShare()`.

**People.** The session object supplies user objects: `sdk->getSessionInfo()->getMyself()` for the local user and `sdk->getSessionInfo()->getRemoteUsers()` for everyone else. Actions on a participant belong to the user helper. To kick someone, call `sdk->getUserHelper()->removeUser(user)`; to hand over the host role, call `sdk->getUserHelper()->makeHost(user)`.

**Subsessions, broadcast and transcription.** Joining a subsession takes its id, as in `sdk->getSubSessionHelper()->joinSubSession(id)`. A broadcast is started from a controller, with `sdk->getBroadcastStreamingController()->startBroadcast()`. Live transcription is switched on by `sdk->getLiveTranscriptionHelper()->startLiveTranscription()`.